**Q: I'm new to this. When people say "AI code migration," what do they mean, and what do the engineers still do?**

Anthropic's July 16, 2026 guide to code migrations with Claude Code defines it as using AI agents to port a production codebase to a new language or framework. The engineers' job shifts: they no longer translate files by hand, and instead they write the migration rules and the verification loops. The agents then translate, compile, and test, continuing until the new code's behavior matches the original's. Anthropic says this approach compresses multi-year projects into weeks. Bun's port from Zig to Rust with Claude Code is one of the guide's examples.